**Troubleshooting: Claude API usage or rate limits don't look as expected**

*Symptom:* A service that calls the Claude Messages API produces surprising usage figures, or its throttling logic doesn't match the limits in force.

**Check which organization the key belongs to.** Inspect the `anthropic-organization-id` header on any API response. Present on all responses since February 10, 2025, it holds the ID of the organization associated with the API key that made the request. If the value is not the organization you were examining, the service is using a key from somewhere else.

**Break the figures down by key.** In the Claude Developer Console, the Usage page and the Cost page can both group by API key, an option added on December 4, 2024. The API keys page gained **Last used at** and **Cost** columns that day, and every column on it is sortable. Sorting by **Cost** shows the most expensive keys, and **Last used at** shows which ones are still active.

**Review how your code models token limits.** Before November 20, 2024, the Messages API had one tokens-per-minute rate limit. It was replaced by two limits: input tokens per minute and output tokens per minute. A client-side throttle that adds input and output tokens into one counter reflects the old scheme and should track them separately.

**Measure inputs before they go out.** If oversized prompts are a suspect, call the Token counting API, which gives the number of tokens in a message before the message is sent to Claude.